**`spend_summary` on a pending increase request**

`spend_summary` is an object in the response of the Claude API's Get Spend Limit Increase Request endpoint, `GET /v1/organizations/spend_limit_increase_requests/{spend_limit_increase_request_id}`. While the spend limit increase request is `pending`, the response includes this object as live data. The summary describes the requester, and it is given at the request's own period, which is `"daily"` in the example response. The live behavior is documented for the `pending` state.